The alerts channel at a brewery management startup fills with failed checks of Anthropic's access records. None of the flagged events carries a `user_profile_id`, so the developer rules out the newer entry format.

That conclusion is mistaken. In the Access Transparency transparency log (beta), each event is stored as a leaf under a numbered version. An `axt-verify` release that cannot rebuild a version reports every event whose leaf uses it as a verification failure and exits with status `1`. This happens even when the event has none of the version's optional fields, such as `user_profile_id` in `0x02`. Leaves of versions that the release does rebuild keep verifying.

The fix is to run a release that rebuilds the version (`v0.2.0` or later for `0x02`) on the same `--state` file. The failures clear, and the append-only check continues from where the last run ended.